For test data, the On-Call Kit, a reference implementation in the anthropics/oncall-kit GitHub repository for putting Claude in a team's incident channel, ships made-up alert threads as fixtures. They sit under `test-fixtures/corpus/threads/`. One example carries the date 2026-07-04 and the explicit label "FICTIONAL — test fixture", so its alert and the patch discussed in it describe no actual incident. That thread is `INC-2048.md`.